# Migration note: moving a home-built agent to Claude Managed Agents

A team runs its own agent: a loop that it wrote, a set of containers for tool execution, and one settings file that mixes prompts with sandbox details. This note maps each piece to Claude Managed Agents.

**The loop is retired.** Claude Managed Agents is a hosted product in which Anthropic runs the agent loop, so the team no longer operates one.

**The containers can be retired or replaced by a worker.** In the default arrangement Anthropic also runs the sandbox and the infrastructure. Every run of the agent is called a session, and each session receives a sandboxed container of its own, provisioned by Anthropic, where the tools execute. A team that prefers to keep tool execution on its side selects an environment of type `self_hosted`, and the tools then execute on the team's own worker.

| Responsibility | Default | `self_hosted` environment |
|---|---|---|
| Agent loop | Anthropic | Anthropic |
| Tool execution | Anthropic-provisioned container, one per session | The developer's own worker |

**The settings file splits in two.** The platform keeps the definition of an agent apart from the place where it runs:

- Tools, skills, model and system prompt go into the agent config.
- Sandbox details go into the environment config.

Because of this split, the question of whose machine executes the tools is answered on the environment side. The team records `self_hosted` as an environment choice, while the agent config continues to describe the tools, skills, model and system prompt.